A $1,000 free cash flow in the first projection year is worth about $954 today when it is discounted at a 10% weighted average cost of capital over half a year. The discount factor is 1 / (1.10)^0.5, which equals 0.9535, and multiplying the unlevered cash flow by it gives the present value. These figures are illustrative only: they are the worked example for the rule `PV of FCF = Unlevered FCF × Discount Factor` in DCF Model Builder, the `dcf-model` skill of the model-builder plugin in Anthropic's anthropics/financial-services repository.